A developer building a recipe-planning agent with a spending cap reopens a session that went idle weeks ago and finds the whole transcript still there. He had assumed old conversations vanished by themselves and wants to know the retention rules.

Sessions in Claude Managed Agents (beta) are stateful resources, and their transcripts persist until the developer deletes them. To get rid of old transcripts, he has to delete them himself.

Managed Agents, session budgets included, is not eligible for zero data retention (ZDR). The one exception is self-hosted Managed Agents under Legacy ZDR. Managed Agents is also not eligible for HIPAA, and that status covers all of its sub-features. These data handling terms apply to the `/v1/agents`, `/v1/sessions` and `/v1/environments` endpoints.